**Tunnel has no CA uploaded yet. Will Claude connect anyway?**

Claude Enterprise, MCP tunnel. Also, who keeps the private keys?

**Answer:** It won't connect: Anthropic doesn't connect to an MCP tunnel that has no certificate authority (CA) certificate. The CA is how Anthropic checks your proxy. In the TLS session from Anthropic to your proxy, Anthropic verifies the proxy's server certificate against the tunnel's CA certificates, and it counts only those that are neither revoked nor expired.

Both private keys, the CA's and the server certificate's, stay with your organization. Guard them carefully, because an attacker who holds either key together with the tunnel's connect token can run a proxy that Anthropic trusts.